A retrieved user profile on the Claude API reports the `data_retention_exemption` status but gives no reason when that status isn't `active`. For a platform whose customers (end customers) apply to Anthropic for zero data retention (ZDR), troubleshooting therefore opens with the end customer. The first question is whether their application is in review, declined, or still approved. The second is whether they linked the user profile to the organization that Anthropic approved. Meanwhile, their requests remain in the workspace with 30-day retention.